On Windows, letting Claude operate apps and the screen is offered by Claude Desktop, which supports it on macOS as well. The Claude Code CLI offers it on macOS, where you turn it on through `/mcp`. Users of the Linux (beta) desktop app can't use it yet. The capability in question is called computer use.